**Q: Capital IQ already has a summary of each company. Why doesn't the S&P Global Sales/BD tear sheet just drop that in as its overview?**

Because the Capital IQ (CIQ) company summary reads like an SEC filing and will lose a non-finance audience, according to the Sales/BD reference in the S&P Global plugin's tear-sheet skill. The reference calls the Company Overview its most important section and tells Claude not to paste the CIQ text. Claude is to rewrite it as 3-5 sentences of plain prose covering five things: what the company does, who its customers are, how it makes money, where it operates, and what makes it distinctive.